**Old recordings can fail before their thinking blocks are examined**

A request body saved from an older Claude model might set `top_k`, `top_p` or `temperature` to a non-default value, force `tool_choice` to `tool` or `any`, send `thinking.type` as `disabled` or `enabled`, or end on an assistant prefill. Replayed to Claude Fable 5.2, each of these is refused up front, so nothing is learned about whether edited history invalidated the reasoning. Convert such shapes first. Prefills are left alone by the replay probe, which reports their 400 as "not evaluated" rather than as a preserved-thinking break.